**`terraform.tfvars` for the Claude apps gateway AWS module**

`terraform.tfvars` holds the operator's values for the Claude apps gateway AWS Terraform module in anthropics/claude-code. It must set `region`, `vpc_id`, `private_subnet_ids`, `corporate_cidr`, `acm_certificate_arn`, `image_tag` and `oidc_client_secret`. The `acm_certificate_arn` value identifies the certificate for the host in `gateway.yaml`'s `public_url`, served by the ALB's HTTPS listener. `oidc_client_secret` is required: Terraform creates the secret and its version from it, and the ECS tasks inject `latest` of that secret at start. With no version, the tasks fail with `ResourceInitializationError`.